**An Enterprise option for Claude Code that Anthropic enables separately**

Buying the standard Enterprise plan doesn't deliver every Enterprise-only Claude Code option. One requires the account to qualify and then needs separate enablement by Anthropic, and that option is Zero Data Retention. For people who sign in with a claude.ai account, no other subscription plan provides a route to it, which rules out Team, Ultra, Max, and Pro.